Owen's finance tooling team labels its environments with metadata, and one label has disappeared from a report. He wants to know whether someone edited the labels, and which one went missing.

The Claude Compliance API settles the first question but not the second. When an environment's metadata changes, the `environment_updated` activity from `GET /v1/compliance/activities` carries an entry of type `metadata` in its `updates` array. Only the number of keys is recorded: `previous_num_keys` before the change and `current_num_keys` after it.

```json
{"type": "metadata", "previous_num_keys": 4, "current_num_keys": 3}
```

An entry like this tells Owen that the environment ended up with one key fewer, and the activity's `actor` and `environment_id` show who changed which environment. The entry does not say which key is gone, so he has to compare the current metadata with his own records.